**Q: Writing my first MCP extension. Since it's optional, can I ignore older versions and design only for the latest of everything?**

You can't. Under SEP-2133 (created 2025-01-21), a Model Context Protocol extension MUST consider and account for backwards compatibility in its design, and being an optional addition to the specification does not exempt it. The requirement has two dimensions. The first is compatibility across core protocol versions, and the second is compatibility across versions of your own extension. The extension framework is purely additive to the core protocol, but an individual extension can still have compatibility concerns, and those are the ones your design has to address.

SEP-2133 is Final and shows the accepted design. The current MCP specification and changelog are authoritative for later changes.